**Ranking exercise: four changes to a cached conversation on Claude Fable 5.1 and Claude Opus 5.5**

Suppose a Messages API conversation of about 101,000 tokens, including a 20,000-token system prompt, sits in the 5-minute prompt cache. Order these changes from most to least expensive for the next request: (A) a per-message effort change, (B) a 25-token edit to the system prompt, (C) a top-level effort change, and (D) a 25-token system message inside the conversation. Effort is the setting that trades cost for intelligence.

Anthropic's October 20, 2026 measurements give the answer. The amounts cover the prompt side of one request at list prices.

| Rank | Change | Claude Fable 5.1 | Claude Opus 5.5 |
| --- | --- | --- | --- |
| 1 | B, system prompt edit | $1.26 | $0.50 |
| 2 | C, top-level effort change | $1.02 | $0.41 |
| 3 | D, system message | $0.026 | $0.020 |
| 4 | A, per-message effort change | $0.025 | $0.020 |

On Claude Opus 5.5, D and A tie at the precision reported.

The two effort options land far apart because of what each kept. With C, the request read the system prompt from the cache and had to write the remaining 81,000 tokens. With A, it read all 101,000 tokens and wrote none.

Option A therefore had the same reads and writes as the baseline, an unmodified request that repeated an earlier one byte for byte. A live conversation would also carry a new turn, and one of about 25 tokens adds less than $0.001.

Option B has a further drawback: when the request sends an earlier thinking block back, the Claude API can return a 400 error on both models.